**Four questions an agent must answer about its mode**

Is fan-out wanted right now? Has the model been given the full mode text? Is an exit notice owed? How many user turns have passed since the last reminder? Anthropic's Claude API orchestration mode example (Python, `claude-opus-5-6`) answers them with `mode_on` (initially `True` unless overridden), `_mode_announced` (`False`), `_exit_pending` (`False`) and `_turns_since_reminder` (0). The history needs no second store: user turns, assistant replies, tool results and system reminders accumulate in one `self.messages` list that carries over from one `turn()` call to the next. All five attributes belong to the `ModeAgent` class. Its reminders rely on mid-conversation system messages, available on supported models and platforms only.